Four categories cover the complaints that developers bring about the Zoom Meeting SDK during triage: signature/auth problems, web environment problems, UI/customization requests, and media problems. A report is placed in a single one of these buckets. This sorting is defined in "Meeting SDK Triage Intake (What to Ask First)", which the Zoom plugin for Claude keeps among its Meeting SDK references in the anthropics/knowledge-work-plugins repository.